**Pairing session: adding a Slack token to a Java agent**

Priya and Tomás were wiring a Claude Managed Agents agent to Slack's MCP server with the Java SDK's beta API. Tomás had opened the agent builder.

"Which method takes the token?" he asked.

"None on the agent," Priya said. "MCP authentication goes in a vault, which is a store of credentials. The credential names its server with `mcpServerUrl`, and a session gets it by attaching the vault."

They already had a `vault`, so she typed the inner part first.

```java
var refresh = BetaManagedAgentsMcpOAuthRefreshParams.builder()
    .tokenEndpoint("https://slack.com/api/oauth.v2.access")
    .clientId("1234567890.0987654321")
    .scope("channels:read chat:write")
    .refreshToken("xoxe-1-...")
    .clientSecretPostTokenEndpointAuth("abc123...")
    .build();
```

Tomás pointed at `scope`. "I expected a list."

"It is one string, and a space separates the scopes. Now we wrap it in the OAuth object, put that in `auth`, and give the credential a display name."

```java
var credential = client.beta().vaults().credentials().create(vault.id(),
    CredentialCreateParams.builder()
        .displayName("Alice's Slack")
        .auth(BetaManagedAgentsMcpOAuthCreateParams.builder()
            .mcpServerUrl("https://mcp.slack.com/mcp")
            .accessToken("xoxp-...")
            .expiresAt(OffsetDateTime.parse("2026-04-15T00:00:00Z"))
            .refresh(refresh)
            .build())
        .build());
```

"Can I reuse these builders when the token changes?" Tomás asked.

"Those two are the creation pair," Priya said. "To update a credential, you switch to `BetaManagedAgentsMcpOAuthUpdateParams`, and its refresh block is `BetaManagedAgentsMcpOAuthRefreshUpdateParams`."

Tomás added `.addVaultId(vault.id())` to the session builder and left the agent definition with just the server's name and URL.